**`SUPPORTED_IMAGE_TYPES` in the TypeScript MCP client**

`SUPPORTED_IMAGE_TYPES` is a set in the TypeScript "Build an MCP client" tutorial (TypeScript MCP SDK 2.0.0 or higher) that lists the image types Anthropic's Messages API accepts: `image/jpeg`, `image/png`, `image/gif` and `image/webp`. An `image` block in a Model Context Protocol (MCP) tool result is converted into a base64 image block for Claude only when its `mimeType` is in that set.

```typescript
if (block.type === "image" && SUPPORTED_IMAGE_TYPES.has(block.mimeType)) {
  content.push({
    type: "image",
    source: {
      type: "base64",
      media_type: block.mimeType as ImageMediaType,
      data: block.data,
    },
  });
}
```